**A worked cost example for two Opus models**

Two million input tokens and one million output tokens come to $35 USD when input is $5 USD per million and output is $25 USD per million. Another million tokens read from the prompt cache adds $0.50 USD. Those rates belong to both Claude Opus 4.8 and Claude Opus 5, so a cost comparison with Claude Fable 5.2 starts from the same numbers for either one. The $0.50 USD figure isn't universal, because cache read prices differ from model to model.